Zoom RTMS (Real-Time Media Streams) bots are described in the RTMS bot guide of the partner-built Zoom plugin, from Anthropic's knowledge-work-plugins repository, as invisible, read-only services. A bot of this kind subscribes to a meeting's media streams over WebSockets. The guide is emphatic on visibility and states: "They do NOT appear in the participant list."